**Q: After uploading to Claude in TypeScript I tried reading `uploaded.file_id` and `uploaded.size`. Which properties should I be using?**

Use `id` and `size_bytes`. The object that `await client.files.upload({ file })` returns from the Claude Files API holds the file's identifier in `id` and its size, in bytes, in `size_bytes`.

```typescript
const uploaded = await client.files.upload({
  file: await toFile(fs.createReadStream("report.pdf"), undefined, {
    type: "application/pdf",
  }),
});

console.log(`File ID: ${uploaded.id}`);
console.log(`Size: ${uploaded.size_bytes} bytes`);
```

The name `file_id` belongs to the other side: it's the key in a Messages API content block where you place that value, as in `file_id: uploaded.id`. This code needs SDK 0.119.0 or later.